**Where's the bibliography at the end of the response?**

*I expected one list of references for the whole answer when Claude uses my `search_result` blocks.*

The Messages API attaches citations to individual text blocks. Every `text` block in the assistant's `content` that draws on a search result has its own `citations` array, while a connecting block between them may carry none. Different blocks can cite different results, as in this shortened response, where most citation fields are omitted:

```json
[
  { "type": "text", "text": "Keys can be generated from the dashboard.",
    "citations": [{ "type": "search_result_location", "search_result_index": 0 }] },
  { "type": "text", "text": "\n\nTo set this up from scratch, you'll need to " },
  { "type": "text", "text": "sign up for an account.",
    "citations": [{ "type": "search_result_location", "search_result_index": 1 }] }
]
```

To show a reference list, walk the blocks, skip those without citations, and gather the `source` and `title` values yourself.